Claire, a finance systems analyst, asked Claude to store a month-end export in S3. The upload failed, and Claude reported `chunked signing (<mode>) is not supported through the proxy`.

Her team's AWS role is connected through Claude Tag's federated agent access, where Agent Proxy signs requests with the role's credentials. It can't sign an upload whose chunks the client signs one by one, which happens when payload signing is on for the profile. Claire can have Claude make either of two changes to the profile in `~/.aws/config`. The first is to remove this line:

```
payload_signing_enabled = true
```

The alternative, which the reason text suggests, is to add this line:

```
request_checksum_calculation = WHEN_REQUIRED
```

Either change makes the client send the upload in a form Agent Proxy signs. Claude then retries, and if the upload still fails, Claire's team should contact Anthropic.